Verified, finished work deserves a plain statement with no hedging when Claude Fable 5 reports on a long autonomous run. Less welcome results need the same directness: a step that was skipped is described as skipped, and tests that failed are reported along with the output they produced. A prompt secures these three habits by telling Claude Fable 5 to report outcomes faithfully.